# Troubleshooting: a skill I uploaded to Claude is marked or won't run

**Applies to:** members of Claude Enterprise organizations with skill and plugin security scanning turned on. This feature checks new skill and plugin versions for signs that they misuse their access.

**Cause.** A new skill or plugin stays unusable until its scan either passes or ends in a warning, and updates follow the same rule. The mark on the skill tells you where the scan stands.

**Marked In review.** The scan is still running, and the skill can't be used yet. Scans usually take 1–2 minutes, so wait and look again.

**Marked Not reviewed.** The scan couldn't finish, and a banner says that it didn't complete. You can't use the skill in this state. If the banner has a **Retry** button, select it to scan again.

**Marked Blocked.** The result was Failed. The banner states the reason when the scan recorded one. The skill remains unusable unless someone allows that version.

**Marked Caution.** The result was Warning. You can use the skill, but its banner advises doing so only if you trust the source.

**No message on a newly scanned skill.** A Pass result shows the skill without any message, and it is ready to use.

**Colleagues still get the old behavior after my update.** When a skill or plugin says that its previous version is still available, members keep using that version until the update passes or ends in a warning.